**Q: Our support agent on Claude Managed Agents reads customer tickets, which anyone can write. Doesn't that mean a human has to approve every file write and page fetch?**

Not if the reach of those tools is small. In Claude Managed Agents (beta), take an agent whose only built-in tools are `read`, `write` and `web_fetch`, with `allowed_domains` on `web_fetch` set to `["help.example.com"]`. Should a ticket steer the agent into using `write` or `web_fetch`, all it can do is change files inside the sandbox or open help center pages.

For that reason, neither tool needs `always_ask`, the permission policy that holds each call for approval. Both can use `auto`, under which the server evaluates each call and allows it, denies it, or pauses for approval. The reasoning for `web_fetch` depends on the domain allowlist, so keep it in place.